Latency for Claude's customer-managed encryption keys (CMEK) on Azure Key Vault is lowest when the vault is in one of two regions, `eastus2` or `northcentralus`. After picking a vault, collect two values that are needed later when the key is added in Claude: its URI and its tenant ID. They are the `properties.vaultUri` and `properties.tenantId` fields returned by this check, which comes before the other setup commands:

```bash
az keyvault show --name <your-vault-name>
```